**Sentry API base URL and headers in the `sentry-api` skill**

The `sentry-api` skill belongs to the `sentry` plugin in Anthropic's claude-tag-plugins GitHub repository. Its endpoint reference, `sentry/skills/sentry-api/references/api.md`, sends every Sentry REST API request to `${SENTRY_URL}/api/0/`. Each request carries a bearer token, and any request with a body also declares JSON content:

```
Authorization: Bearer ${SENTRY_TOKEN}
Content-Type: application/json     # on any request with a body
```

For Sentry's official API documentation, the reference points to `https://docs.sentry.io/api/`.